**When a test command is denied during a Claude Security scan**

A test command run by a fix-checking agent can be denied by auto mode's classifier. The remedy in the Claude Security plugin's GitHub Action is an allow rule given in the `claude_args` input. Not every rule survives: `Bash(npm run:*)` is one that Claude Code drops. Tests may also depend on a job variable like `NODE_ENV`. List such names, never that of a secret, in `scan_variables`, with spaces or line breaks between them.

```yaml
          claude_args: --allowedTools "Bash(npm test:*)"
```